Beekeepers log hive inspections by chatting with an agent, and in late summer the developer wants to add a honey-yield calculator to a conversation that is already open. The first attempt sent only the new tool, and the conversation lost all its others.

In Claude Managed Agents, `sessions.update()` treats any array it is given as a full replacement, so appending a tool to a session takes three steps:

1. `GET` the session to read its current tools.
2. Add the calculator to that list.
3. `POST` the whole list back as `agent.tools`.

The session must be `idle` for the update. While modifying the list, keep the toolset's `default_config` and `configs`, plus the `permission_policy` on each custom tool. If they are lost along the way, the policy falls back to `always_allow` and the web tools are re-enabled.